Paloma began building a booking page for her climbing gym with Codex, and the payment step is still unfinished. She wants to carry on in Claude without retelling the whole project, and she may later pass it to GitHub Copilot.

The handoff-work skill in the XMemo plugin for Claude is built for such transfers. XMemo is a user-owned memory that Claude shares with the user's other AI tools. The skill works in both directions: it prepares an XMemo handoff or receives one. A handoff can run between Claude sessions or between compatible AI agents such as Claude, Codex, GitHub Copilot, or Kiro. The plugin's listing says to use it when switching agents or transferring unfinished work. In Paloma's case, receiving applies when the booking page arrives in Claude, and preparing applies when she sends it on to GitHub Copilot.